**`~/.claude/paste-cache/`**

`~/.claude/paste-cache/` is where Claude Code keeps the content behind each `[Pasted text #N]` placeholder, the stand-in for a collapsed large paste. Because of this cache, a prompt recalled from command history and resubmitted sends its full pasted content again, including in a later session. The files are not permanent. Those older than `cleanupPeriodDays` are deleted under the retention sweep rules, so a recalled prompt can point to pasted text that no longer exists.